Anthropic-managed Skills and custom Skills were the two kinds in the first Agent Skills release, a beta dated October 16, 2025. A Skill is a folder of instructions, scripts, and resources that Claude loads dynamically. The Anthropic-managed kind came prebuilt for PowerPoint (.pptx), Excel (.xlsx), Word (.docx), and PDF files. The custom kind was uploaded through the Skills API, at the `/v1/skills` endpoints, to package domain expertise and organizational workflows. Skills required the code execution tool to be enabled.